**Steps in the deck-refresh workflow?**

There are four phases in the deck-refresh skill, which belongs to the pitch-agent plugin in Anthropic's financial-services repository and swaps new numbers into an existing presentation:

1. Phase 1 gets the data.
2. Phase 2 reads everything and finds everything.
3. Phase 3 presents the plan and gets approval.
4. Phase 4 executes, preserves and reports.

The third phase is an approval gate. The skill's instruction to Claude is "Don't edit until the user has seen the plan", so the edits of Phase 4 come only after the user has been shown the proposed changes.